**Cache TTL and pre-warmed entries in the Claude Messages API**

The cache TTL, the lifetime of a prompt cache entry, applies to entries written by a pre-warm request (a `max_tokens: 0` call) too. The default cache lasts 5 minutes, so keeping it warm means sending a new pre-warm request at least every 5 minutes. When gaps between user requests run longer than that, the 1-hour cache duration is the option to use instead.